**Q: I've got two bids in and a third supplier dragging their feet. Do I have to wait for all of them before Claude for Manufacturing will compare the quotes?**

You don't have to wait. The supplier-quote-request skill may run the bid comparison on the bids in hand. The condition is that the comparison itself says a supplier has not responded, giving the count, the supplier's name and the days past due. The skill's example wording is *"2 of 3 bids; Example Metalworks has not responded, 6 days past the 28 Oct due date"*. The decision stays with you as the buyer, including whether to wait for the missing bid.